Taking photos or recordings for commercial purposes at Code with Claude 2026 needs Anthropic's written consent in advance, while attendees' own photographs are allowed only for personal, non-commercial use. Sessions designated confidential or no-recording will carry clear markings that attendees have to obey. Attendance itself counts as consent to being filmed, photographed or recorded by Anthropic or its representatives for educational, promotional and marketing purposes. These photography rules are part of the Code with Claude Code of Conduct.